`IZoomVideoSDKShareAction` is the object used for share subscription in the Zoom Video SDK for Windows. The partner-built Zoom plugin in anthropics/knowledge-work-plugins lists eight methods on it and marks `getRemoteControlHelper()` as being for Windows and Mac. Its share pipe is a raw data pipe with `subscribe(resolution, delegate)`.

```
getShareCanvas()                → IZoomVideoSDKCanvas*
getSharePipe()                  → IZoomVideoSDKRawDataPipe*
getShareStatus()                → ZoomVideoSDKShareStatus
getShareType()                  → ZoomVideoSDKShareType
getShareSourceId()
getShareSourceContentSize()     → ZoomVideoSDKViewSize
isAnnotationPrivilegeEnabled()
getRemoteControlHelper()        → IZoomVideoSDKRemoteControlHelper*
```